**The event `id` in the Claude for Government Compliance API**

`id` is the identifier on every audit event returned by the Claude for Government Compliance API, for example `activity_01js0example000000000000`. Its values are stable and unique, which makes it the field a collector should deduplicate on. With that deduplication in place, the collector can safely retry a page, or send a `since` start time that overlaps an earlier run, and the SIEM will not end up with duplicate records.